**When the current setup wins twice**

A Claude API workload's existing setup, called the baseline, competes in every pass of a measured latency search and can come out ahead. It may be the fastest eligible option at today's cost per task or below, and also the fastest eligible option inside the cost limit. Eligible here means clearing the quality bar, holding any limit on a second wait and staying within the cost limit. If the baseline takes both places, the finding is "no changes recommended".